Before a status change can be applied to a progress display, the application has to work out which todo it targets. A tracker built on the Python Agent SDK doesn't rely on a single key name when it reads the `ToolUseBlock` for a `TaskUpdate` call. It chains three lookups on `block.input` with `or`, and if all of them come back empty it ignores the call entirely. The first key consulted is `taskId`, with `id` and then `task_id` as fallbacks.

```python
task_id = block.input.get("taskId") or block.input.get("id") or block.input.get("task_id")
```